An analyst named Kofi is laying out a table of the certificates on his company's tunnel, to be filled from Terraform. Before naming the columns, he needs to know what information comes back for each certificate.

In the Anthropic Terraform provider, the `anthropic_beta_tunnel_certificates` data source returns a list called `items`. Every entry in it has six attributes, and all of them are read-only strings:

- `id` identifies the certificate.
- `tunnel_id` identifies the tunnel it is registered against.
- `fingerprint` is its SHA-256 fingerprint.
- `created_at` records when it was registered.
- `expires_at` records when it expires.
- `archived_at` records when it was archived.

Kofi can make six columns with those names. Two of them may have empty cells: `expires_at` is `null` for a certificate that does not expire, and `archived_at` is null for one still in the trusted set.